Sometimes a plugin version submitted to the Claude plugin directory has to wait for an Anthropic reviewer to read it before going live. The version hasn't been rejected, and the finding doesn't stop you from submitting. Expect that the wait may recur, since the scan that follows submission can place an identical hold on every later version. This result is called "Held for a reviewer", and the developer portal's validation report shows it as **Policy hold**.